Climbers type requests such as "Plan four weeks of finger training" into a gym's coaching app. The backend holds each request as a plain Python string, and the developer must turn it into something an agent session accepts.

With Claude Managed Agents (beta, header `managed-agents-2026-04-01`), the request becomes a `user.message` event. The event is an object with two fields: `"type": "user.message"` and `content`, an array of blocks. The string goes into the `text` field of a text block. The whole object is then placed in the `events` list of the Python SDK's send method:

```python
request = "Plan four weeks of finger training"

client.beta.sessions.events.send(
    session.id,
    events=[
        {
            "type": "user.message",
            "content": [{"type": "text", "text": request}],
        },
    ],
)
```

There are two lists to keep straight: `events` holds events, and `content` holds blocks. If the app also streams the reply, it opens the stream before making this call.